Two kinds of traffic fall outside a Windows egress filter tied to a sandbox account: traffic that a system service carries for the sandboxed process, and sockets created after the process has put a different token on a thread. Otherwise, outbound connections by processes running as `srt-sandbox` are blocked, with loopback to the proxy port range, where the proxies listen, as the exception. This machine-wide Windows Filtering Platform (WFP) filter set is how Anthropic Sandbox Runtime (`srt`) channels network access on Windows.